**Finding out whether a Claude Code advisor call produced guidance**

A failed call to Claude Code's deprecated advisor tool (a second model that Claude consults mid-task) shows `Advisor unavailable (<error_code>)`, where the parentheses hold the returned code. A refusal shows `Advisor declined to advise on this request`, and any reason supplied opens with `Ctrl+O`. A successful call confirms that the conversation was reviewed, and the same `Ctrl+O` shortcut displays the advice if it came back in readable form. These three results, called Unavailable, Declined and Reviewed, are reported on the transcript's `Advising` line, which names the advisor model during the call.